**`println()` in a Kotlin STDIO MCP server**

Kotlin's `println()` function writes to standard output (stdout) by default, which makes it forbidden in a STDIO-based Model Context Protocol (MCP) server. A STDIO-based server communicates over standard input and output, and text written to stdout corrupts the JSON-RPC messages and breaks the server. A Kotlin STDIO server must therefore never call `println()`. Its log output belongs in a logging library that writes to stderr or to files.